**Q: On a fresh machine I ran `claude --version` and it worked, but there's no `~/.claude.json`. Is my install broken? What's even in that file?**

That's expected behavior. When `~/.claude.json` is missing, Claude Code doesn't create it for `--version` or `--help`. It creates the file when you start a session or run a subcommand such as:

```bash
claude auth status
```

The file stores app state, account details, UI toggles, and your personal Model Context Protocol (MCP) servers, which connect Claude to external tools. It exists only at global scope and isn't something you commit to a repository.